**Q: Bash isn't in my `allowed_tools`, yet a Bash call succeeded during my Agent SDK workflow run. Bug? And why was I never asked for approval?**

A: Both are expected. The Claude Agent SDK has no interactive permission prompts. Tool calls follow the permission rules you configure, which is why a dynamic workflow run (a Claude-written script that coordinates subagents) should set an explicit `allowed_tools` list. In Python:

```python
options = ClaudeAgentOptions(
    allowed_tools=["Read", "Write", "Edit", "Glob", "Grep", "Workflow"],
    permission_mode="acceptEdits",
)
```

There is one exception to keep in mind. Non-interactive runs auto-allow read-only commands and deny the rest, so a read-only call such as Bash may still succeed even though it sits outside the allowlist. A command outside the list that isn't read-only gets denied.